**`always_ask` and `auto`: the policies behind an `:ask` (Claude Managed Agents beta, Ruby)**

`always_ask` and `auto` are tool permission policies, and each can leave a tool call paused with `evaluated_permission` equal to `:ask`. Under `auto`, the pause happens when no determination was reached. The client replies with `user.tool_confirmation`, copying the event's `id` into `tool_use_id` and setting `result` to `"allow"` or `"deny"`. Runs that no one is watching get `"deny"`.

```ruby
client.beta.sessions.events.send_(
  session.id,
  events: [{type: "user.tool_confirmation", tool_use_id: event.id, result: "deny"}]
)
```